**Fallback works fine in our main request path, but refusals keep leaking out of our background jobs. We installed the client-side middleware, so doesn't it cover everything?**

No. Client-side fallback middleware for the Claude API handles calls to the beta Messages methods only. A call made through any other method isn't handled by it, so the middleware won't retry that call's refusal (`stop_reason` of `refusal`) on another model.

What you describe looks like a request that skipped the fallback. Typical senders of such requests are retry handlers, background workers, and subagents, any of which may send a request without fallback. Go through each place that calls Claude, and confirm that it has fallback set up and, where you depend on the middleware, that it uses the beta Messages methods.